**Q: I write on a Mac, and my `.ps1` changes to anthropics/financial-services show no encoding trouble there. So curly quotes and em dashes are safe to leave in?**

They aren't. The repository's CLAUDE.md says the encoding problem is invisible on macOS and fatal on Windows, so a clean result on a Mac won't reveal it. Windows PowerShell 5.1 reads a `.ps1` without a byte order mark in the machine's ANSI code page, and such characters can stop the script from parsing. The rule is to keep `.ps1` files pure ASCII, which means writing `--` instead of `—`. The rule is also gated: `python3 scripts/check.py` rejects non-ASCII bytes in a `.ps1` that lacks a UTF-8 BOM.